**Unavailable commands in Claude Code**

Unavailable commands are Claude Code slash commands that aren't available to you. Claude Code leaves most of them, though not all, out of the `/` command menu, so filtering the menu usually won't show them. Submitting one gives one of two results: "Unknown command", or a message that says why the command is unavailable. These differ from hidden commands such as `/heapdump`, which are available and run when you submit the full name.